**Post-incident review: a leftover shell variable during a Compose rollback**

This illustrative review covers a redeploy of self-hosted Claude Managed Agents 0.17.0 on Docker Compose.

**What went well.** The old `.env` had no `CMA_SANDBOX_WORKSPACE_KEEP` line. The operator knew that an absent line means the default limit of 7 days for idle cleanup, the process that deletes an idle session's `/workspace` files. She added `CMA_SANDBOX_WORKSPACE_KEEP=0` and set the same value in the new `.env`. The line would have been safe even on a release with no idle cleanup.

**First finding.** Her terminal still exported `CMA_SANDBOX_WORKSPACE_KEEP` from earlier testing. A value in the terminal overrides the `0` in `.env`, so cleanup stayed on. On 0.17.x or earlier, cleanup can delete files that are still needed.

**Second finding.** The same terminal exported `ANTHROPIC_API_KEY` and `ANTHROPIC_BASE_URL`. Compose passes these variables, along with `ANTHROPIC_AUTH_TOKEN`, to the server, and the server uses them for model calls.

**Third finding.** She stopped the sandboxes as soon as the last running session finished. Idle sandboxes need time to save their memory store files. The required pause is 1 minute more than `CMA_SANDBOX_MAX_IDLE` in the new `.env`, and with default settings it totals 2 minutes.

**Actions.** The runbook now opens with these commands:

```bash
unset ANTHROPIC_BASE_URL ANTHROPIC_API_KEY ANTHROPIC_AUTH_TOKEN
unset CMA_SANDBOX_WORKSPACE_KEEP
```

It also tells the operator to read `CMA_SANDBOX_MAX_IDLE`, add a minute, and wait that long before running `docker compose stop sandbox`.